Model deprecations on Claude Platform on AWS happen on the first-party Claude API's lifecycle schedule, so deprecation and retirement dates are shared between the two. Claude Opus 4.5, with ID `claude-opus-4-5`, is a deprecated model on that schedule. Claude Code can update a project to a newer model when given this prompt:

```text
/claude-api migrate this project to the latest Claude Opus model
```